The session list in the Console session viewer for Claude Managed Agents displays each session's ID, name, status, agent, tokens in and out, and cost. It can be filtered by status or created time, and searched by ID. The viewer, which is open to Developers and Admins only, also includes a timeline minimap that draws one lane per thread in multiagent sessions.